**What happens in the login bug demo Anthropic uses to show Claude coding?**

The illustrative demo on Anthropic's coding solutions page (claude.com/solutions/coding) has Claude investigate an authentication error. It examines `src/services/authService.js`, `src/components/Login.jsx` and `src/store/authSlice.js`, then runs the login flow, which surfaces the error "401 Unauthorized: Token expired".

Claude reports three root causes: the token refresh mechanism does not handle expired tokens correctly, the refresh token is missing from the request header, and error handling for 401 responses is improper. It next updates `authService.js` with proper refresh logic, updates the request interceptor for 401 handling, and tests the fix. The demo ends with three passing checks: a successful login, working token refresh, and proper redirection on expired tokens.